`server-side-fallback-2026-07-01` is the beta header that the server-side `fallbacks` parameter of the Claude API needs, and both are sent on the beta messages call. The parameter opts a request in to refusal fallbacks, meaning fallback models for a refused request. Nothing is enabled automatically: a refused request with no fallbacks simply stops. New code for Claude Fable 5.2 (`claude-fable-5-2`) should include `fallbacks` by default. In the Claude Java SDK, the beta `MessageCreateParams.builder()` expresses it like this:

```java
.fallbacksDefault()
.addBeta(AnthropicBeta.SERVER_SIDE_FALLBACK_2026_07_01)
```